# Office hours: questions about thinking and tools on the Claude API

*A developer new to Claude Platform asks a colleague about agents that use thinking, the reasoning that Claude does before it answers. They plan to use `claude-sonnet-5-6`, one of the models that support the feature.*

**I learn best by building something. What has Anthropic published?**

The thinking documentation has two examples you can work through. One is called "Streaming thinking summaries". The other is "Build an agent that thinks across tool calls", and since your project calls tools, that is the closer match.

**What would I end up with?**

A small inventory agent. You build it on Claude, and it brings thinking and tool use together in one program.

**I assumed that an agent thinks once, makes a plan, and then only runs tools.**

It isn't limited to that. The inventory agent reasons between its tool calls, so thinking can take place partway through a job and not just at the opening.

**And when the user sends a second message, does the agent start from nothing?**

The agent in that example doesn't. It holds on to its reasoning from one turn to the next, which shows that a tool-using agent can carry reasoning through a conversation.

**What does my own code have to do?**

Store the thinking blocks that come back in responses. Sending them back is required during a tool loop. In other turns it is recommended, because the models that keep earlier blocks use that reasoning.

**What if I later move the conversation to a different model?**

Send the blocks unchanged. The API drops a block that the new model can't read and doesn't bill you for it. Not every switch keeps the reasoning, so check Anthropic's guidance titled "Switch models and back".